**Q: I'm adding a progress bar for file transfers in a Zoom Video SDK app on Windows. A teammate told me the SDK's progress struct already carries a percentage alongside the sizes. Is that so?**

Your teammate is right. The struct is `FileTransferProgress`, and it has three fields: `transferredSize`, `totalSize` and `percentage`. The Zoom plugin's Windows API reference in anthropics/knowledge-work-plugins defines it this way:

```cpp
struct FileTransferProgress {
    unsigned long long transferredSize;
    unsigned long long totalSize;
    float percentage;
};
```

Both size fields are `unsigned long long`, and `percentage` is a `float`. The struct's name has no `ZoomVideoSDK` prefix, unlike the related struct `ZoomVideoSDKFileStatus`, which is the one for file transfer status.